A chain of veterinary clinics has a status board where, once an admin vouches for a Claude security setting, the row stays marked "signed off" forever. The developer suspects some marks are stale.

Those sign-offs are attestations on the Security posture page in claude.ai Organization settings: a person's recorded statement about a control, meaning a recommended setting or practice. An attestation stays in effect until one of three things happens:

- Someone clears or changes it.
- Its end date, `review_date`, arrives. That date falls 90 days after the save, unless the person saved without an end date.
- On an automatic or information-only control, the current value changes, or, for an accepted risk on some automatic controls, the check passes.

For a Claude Enterprise organization, the board can refresh each row from the Compliance API's Security posture results endpoint, which gives the result at request time.